A ferry operator's schedule-change announcer has just traded its Okta sign-in for access to Claude. The developer now has a response on screen and no idea which parts of it to trust as proof.

This trade is the exchange step of Workload Identity Federation (WIF) on the Claude API: the workload hands Anthropic a signed JSON Web Token (JWT) issued by Okta and receives a short-lived Anthropic token in return. Two fields mark a successful exchange. The first is `access_token`, whose value begins with `sk-ant-oat01-`. The second is `expires_in`, a number measured in seconds, so it should not be read as minutes or milliseconds. Okta's own token response also has a field called `access_token`, which makes the `sk-ant-oat01-` prefix a handy way to recognize the token that Anthropic returned.